**Q: Can't find the keyword argument for passing `BetaFallbackState` to `create()`. What's it called?**

You won't pass it as an argument. In the Claude Python SDK, `BetaFallbackState` is applied as a context manager: create it, then make the request inside a `with` block. The object belongs to client-side fallback (beta), the middleware that retries refusals on models you list, and it records the model that took over so later turns skip the one that declined. Import it from `anthropic` together with `Anthropic` and `BetaRefusalFallbackMiddleware`:

```python
from anthropic import Anthropic, BetaFallbackState, BetaRefusalFallbackMiddleware

client = Anthropic(
    middleware=[BetaRefusalFallbackMiddleware([{"model": "claude-opus-4-8"}])],
)
state = BetaFallbackState()

with state:
    response = client.beta.messages.create(
        model="claude-opus-5-5",
        max_tokens=1024,
        messages=[{"role": "user", "content": "How do I prevent buffer overflows in C?"}],
    )
print("Served by", response.model)
```

Keep one state per conversation, and wrap each of that conversation's requests in it.